Changing a prompt can break the cache, and with millions of users that raises cost. Base44's evaluations nonetheless had no test for cache hits. The omission was spotted and fixed during a rebuild of the Base44 system prompt, and it was the model doing the rebuild, Claude Fable 5, that raised it, as Anthropic recounted in its customer story of July 15, 2026.